Where a commerce agent runs decides which reference piece it starts from. A scheduled job takes `run_morning_digest.py` as its model. A console shows every `ui` event as a block with a label. A surface that needs one response per turn uses a buffered shell, which sends that turn's events minus `ui_partial`. On the Agent SDK, the role's `make_options` is the entry point; on Managed Agents, it is the role's `managed-agents/` directory and `scripts/deploy_managed_agent.sh`. The mapping comes from the `/scaffold-commerce-agent` command of commerce-builder in `anthropics/commerce-agents`.